Each bug report filed against a running-club results site should kick off an agent that works on the site's GitHub code. The agent, its environment and a vault with the GitHub MCP credential are already set up, and the Java developer wants a complete template for the call that starts the run.

In Claude Managed Agents that run is a session. The Anthropic Java SDK's GitHub example puts five settings on `SessionCreateParams.builder()`: the agent, the environment, `asyncTools`, the vault and the repository resource. The built parameters go to the beta method `client.beta().sessions().create(...)`.

```java
var session = client.beta().sessions().create(SessionCreateParams.builder()
    .agent(agent.id())
    .environmentId(environment.id())
    .asyncTools(BetaManagedAgentsSessionAsyncToolsEnabledParams.builder().build())
    .addVaultId(vault.id())
    .addResource(BetaManagedAgentsGitHubRepositoryResourceParams.builder()
        .url("https://github.com/org/repo")
        .mountPath("/workspace/repo")
        .authorizationToken("ghp_your_github_token")
        .build())
    .build());
```

Agents are persistent, so the bug-report handler reuses the stored agent ID and does not call `agents().create` in the request path.